Should the environment's allowed hosts be checked, or should the call be relocated? For code in a Claude Managed Agents cloud sandbox with `limited` networking, the answer depends on what the error says. When it identifies a host that was blocked, the hosts permitted by the environment are the place to look. When it uses a Claude API restriction message, for instance `Access restricted by network policy. Contact IT Administrator.`, moving the call outside the sandbox is the fix. Both cases share the status code 403. Managed Agents is in beta (header `managed-agents-2026-04-01`).